Every spring, a delivery driver puts off his return until the last week. He has nothing to hide; he is afraid of getting a number wrong without realizing it. His daughter wonders whether tax software makers think about people like him.

Intuit, the maker of TurboTax, names this worry directly. "There is a lot of fear associated with doing your taxes because you're worried about unintentionally making a mistake," says Nhung Ho, Vice President of AI at Intuit, in Anthropic's case study on the company. Ho adds: "We want to build experiences that help our customers feel much more confident at every step."

To further boost filer confidence, Intuit integrated Claude into its AI financial assistant, Intuit Assist for TurboTax, which explains tax calculations simply during federal tax reviews.